During checks for a language-school scheduling app, three authorization tests pass and one fails. The developer fixes the setting and plans to rerun just that one, at midday while the booking agents are busy. An upgrade is also on next month's calendar.

For a Keycloak realm that accepts workload authorization grants from a self-hosted Claude Managed Agents deployment, a failed test means fixing that check and then repeating every test. The tests are repeated after any upgrade as well.

Timing matters too. Run them while no agent works, because three of the four configuration changes can stop any agent: altering the MCP server's URL in the scope mappers, altering the **Custom audience mapping** value, and replacing the claim name in the `jwt-claim-enforcer` executor. Role removal, which is done on the test agent's user, is the exception. Delete that user when testing ends, since starting its sessions gives access to every scope.